**Q: Claude Desktop won't finish SSH setup to one of our Linux servers. The server prints a login banner and uses `ForceCommand`. Should I strip the banner?**

Leave the banner and look at `ForceCommand`. Claude Desktop v6.28899.2 (2026-11-19) changed SSH setup in Code to not connect to a Linux, macOS or Git Bash host whose login wrapper, `ForceCommand` or startup file drops or changes the first line that setup's first command prints. A banner printed before that line doesn't trigger the refusal.

To diagnose it, open `ssh.log` on your own computer, not on the server. It shows what came back instead of the expected line. Then check the `ForceCommand`, any login wrapper and the startup files for whatever alters that output.